**The final quiz of AI Fluency for students**

Claude Academy's course "AI Fluency for students" closes with a single assessment, the course quiz. It contains 8 questions, and Claude Academy lists it as taking 6 minutes. Dividing the listed time by the number of questions gives an average of 45 seconds per question.

The quiz is a review. Its questions return to subjects from the course:

- the 4D Framework;
- using AI as a learning partner;
- using AI in career planning;
- what it means to be the human in the loop.

Passing depends on a percentage. A learner needs a score of 80% or higher, so a result of exactly 80% is a pass and anything lower is not.

A student who wants to prepare can use the subjects above as a checklist. Before opening the quiz, the student might try to explain the 4D Framework aloud, describe how AI can serve as a partner in studying and in planning a career, and say in plain words what being the human in the loop involves. Any subject that is hard to explain is the one to review first, because with only 8 questions and an 80% pass mark there is little room for a weak area.